Harness errors are eval failures recorded by the runner, as opposed to grader verdicts, where the grader assessed a case and scored it. The `/claude-api hillclimb` workflow for improving a Claude-powered app against a fixed eval separates the two before round 1. Every baseline case that scored zero is classified, not just a sample. The evidence is the per-case error field or the errors sidecar, wherever the runner records its failures. Cases classed as harness errors are excluded from the scored denominator.